**Briefing: cybersecurity products that use Claude**

*Context.* Powered by Claude, found at claude.com/partners/powered-by-claude, is a curated list of businesses that use Claude "to build better, faster, and safer." Cybersecurity is one of its category tags, alongside Coding tools, Creative content, Business intelligence, Data and analytics, and Communications. This briefing covers four products with the Cybersecurity tag, as their vendors describe them.

*Investigating alerts.* The Arctic Wolf AI Security Assistant works inside Arctic Wolf's Aurora Platform, where it gives customers self-guided access to security insights. It draws on two things together: the platform's data lake and the expertise of Arctic Wolf's global SOCs (security operations centers). Elastic addresses alerts through Elastic Attack Discovery, which uses Claude to analyze alerts in a customer's environment and identify threats. The company calls itself the "Search AI company" and runs search, observability and security on a unified platform built on Elasticsearch. By its listing's account, more than half of the Fortune 500 rely on Elastic's solutions.

*Managing vulnerabilities.* Cogent presents itself as the world's first AI Taskforce for enterprise cybersecurity teams and says it fully automates the Vulnerability Management lifecycle. Hai is HackerOne's coordinated team of AI agents. It analyzes findings, prioritizes validated risk, generates guidance and mobilizes fixes.

*Overlap in tags.* Elastic and Cogent are tagged both Cybersecurity and Data and analytics, while Arctic Wolf's assistant and Hai carry the Cybersecurity tag alone.